# How a call finds its toolset when Claude has both a browser and a desktop

A toolset, in the Anthropic Python and TypeScript SDKs, is an object that groups related tools and hands each call to a driver you supply. The browser toolset and the computer toolset are both in beta, and one request can offer Claude both. You list the two instances together, as in `tools=[browser, desktop]`.

**Routing.** Every call names its destination in `toolset_name`, whose value is `browser` or `computer`. The tool runner, the SDK helper that drives the agentic loop, reads that value and delivers the call to the instance that matches.

**Ordering.** A single toolset executes its calls one at a time. No option switches this off.

**Failure.** Imagine a turn that holds four calls: computer A, browser B, computer C and browser D. If A fails, the tool runner skips C, because C comes later in the turn and belongs to the same toolset. B and D are not skipped. Skipping stays inside the toolset where the failure happened.

**Without the tool runner.** A loop you write yourself has to reproduce these rules. Compare the call's `toolset_name` with each instance's `toolset_name` (`toolsetName` in TypeScript), and answer the call with `tool_result` (`toolResult` in TypeScript) on the matching instance. Keep a separate record of failures per toolset in each turn. When you skip a call, reply with the skipped-call text of that call's own toolset, since the browser and the computer each have their own.